**Four claims about the Claude Enterprise MCP tunnel stack, each checked**

**Claim 1: "Installing under the name `mcp-tunnel` again just adds a second copy."** False. When an install already carries that name, a new install that reuses it can replace the stack that is running. Don't touch the existing install, and choose something like `mcp-tunnel-3` for the new one.

**Claim 2: "Any Helm release name works equally well."** False. Suppose you call the release `tools`. Because that name doesn't contain `mcp-tunnel`, the names of the Deployment, Secret, and Job start with `tools-mcp-tunnel`, following the pattern `<release-name>-mcp-tunnel`. The commands in the MCP tunnel documentation then miss those objects. A release name that includes `mcp-tunnel` avoids the problem.

**Claim 3: "After copying images to a private registry, I should write their digests into my Helm values."** Usually false. For plain copies, give `gateway.image` and `tunnel.client.image` a `repository` and nothing more, which lets the chart supply the digests. The claim becomes true for images that you built to include a forward proxy's certificate authority (CA), because those take a `digest` value as well.

**Claim 4: "`forward-proxy-ca.crt` always holds exactly one CA."** Almost true. This file supplies the forward proxy's CA when you build those images, and it has two entries during one period only: a change of the forward proxy's CA. Ahead of the change, the old and new certificates go in together, and you build, pin the digests, and apply the change. Once the forward proxy has switched, you remove the old certificate and go through build, pin, and apply a second time.